**Q: I've been doing web exports for years: make a Blob, create a `blob:` URL, point an `<a download>` at it. In my MCP App inside Claude, nothing happens on click. Would switching to a `data:` URL fix it?**

No, a `data:` URL fails too. Claude runs your MCP App's UI in a sandboxed frame, and in that frame no download starts from an `<a download>` link, a `blob:` URL, or a `data:` URL. Send each export through `app.downloadFile` from the MCP Apps SDK instead (`@modelcontextprotocol/ext-apps` 1.1.2 or later). You pass the file's data in the request, and Claude asks the user to confirm before the download starts. Check `app.getHostCapabilities()?.downloadFile` first, because Claude doesn't offer downloads in every place your app's UI can appear.